An application that never calls on-demand compaction (the Claude API beta that summarizes older turns when asked) can still lose Claude's earlier reasoning. If its own code replaces old messages with a summary and keeps recent turns, the thinking blocks in those turns stop being valid. The deciding factor is whether the prefix check runs on the request. That check belongs to preserved thinking, on models such as Claude Fable 5.1, and it tests returned thinking against the conversation behind it, whether or not on-demand compaction is in use.